Four components cover four WordPress tasks in one Claude marketplace plugin. Creating a plugin from wordpress-plugin-boilerplate falls to new, and upgrading an existing plugin or theme repo to that standard falls to adopt. Producing the icon, banner and screenshots for the directory is the work of assets. Preparing for WordPress.org review belongs to submit. Together, adopt, assets, new and submit are what the listing for WP Repo Standard shows as included.